**Line feedback and other branches**

When one line of Claude's work in a Claude Code cloud session needs fixing, open the diff view, comment inline on that line, and send the comment to Claude along with your next message. Sometimes the session's base branch, which is the default point of comparison, isn't the branch you care about. Any other branch in the repository can be chosen by selecting **Compare against**.